**Q: I've got a lookup tool on my MCP server, and callers should pass either an ID or a name. Can the schema express that, or do I need two tools?**

A: One tool is enough. Model Context Protocol (MCP) proposal SEP-2106 (created 2026-01-06, Final) allows composition keywords such as `oneOf` in `inputSchema`, the schema for a tool's arguments, while `"type": "object"` stays required at the top level. Its `find_resource` example does what you describe:

```json
{
  "name": "find_resource",
  "description": "Find a resource by ID or name",
  "inputSchema": {
    "type": "object",
    "oneOf": [
      {
        "properties": { "id": { "type": "string", "format": "uuid" } },
        "required": ["id"]
      },
      {
        "properties": { "name": { "type": "string", "minLength": 1 } },
        "required": ["name"]
      }
    ]
  }
}
```

Be aware that pre-SEP clients may fail to validate an `inputSchema` containing keywords beyond `type`, `properties` and `required`.